**While paging Security posture activities, my code recalculates "now minus 4 hours" before each request and sends only `after_id` on later pages. Is that OK?**

Both habits need to change. A scheduled read of the Compliance API Activity Feed keeps the same query for the whole run. Compute `created_at.gte` once, at the start of the run, in UTC and URL-encoded, and reuse that value. Send the same filters and the same `order` on every page, adding `after_id` to them instead of replacing them:

```text
query = activity_types[]=org_security_control_attestation_updated
      & created_at.gte={now - 4 hours}
      & order=asc
      & limit=5000

first page:  GET /v1/compliance/activities?{query}
later pages: GET /v1/compliance/activities?{query}&after_id={cursor}
```

Here `cursor` is the previous page's `last_id`. A new `created_at.gte` is calculated only when the next run begins.